Program Files is the preferred location for an OpenSSH client named for Claude Desktop on Windows, wherever packaging allows it. Under `AppData\Local`, the user and any program that runs as the user can replace the client and the files that it loads. The user can then get around the `sshClientPath` and `sshHostAllowlist` settings. A replaced client also sees SSH passwords and key passphrases, saved passwords included, and everything that the SSH remote session sends and receives.